**Regenerating our open-source notices file. What license do I record for Anthropic's `ant` CLI 2.0.0 and Python SDK 2.0.0?**

Record Apache 2.0 for both. The versions of the Claude client SDKs and the `ant` CLI released on October 21, 2026 were licensed under Apache 2.0 instead of the MIT License.

The switch applied to every release in that batch, so update your entries for any of these that you ship: Python SDK 2.0.0, TypeScript SDK 1.0.0, C# SDK 13.0.0, Go SDK 2.0.0, Java SDK 3.0.0, PHP SDK 1.0.0, Ruby SDK 2.0.0 and `ant` CLI 2.0.0. They were the same releases that started sending API version `2026-10-21` by default and that included breaking changes unrelated to the API version.